**Where do I find the IDs of the agent and environment that `ant apply` created?**

*I've been copying them by hand. Is there something I can script against?*

Read them from `claude-lock.json`, the file in which the `ant` CLI's `ant apply` command tracks the Managed Agents resources it manages. Under `resources`, every key is a resource file's path, written as the plan prints it, and the entry holds an `id`. With `jq`:

```sh
AGENT_ID=$(jq -r '.resources["./agents/summarizer.md"].id' claude-lock.json)
ENV_ID=$(jq -r '.resources["./environments/cloud.yaml"].id' claude-lock.json)
```

Swap in your own paths, matching the plan's spelling, which in these examples includes the leading `./`. Those two variables are what you pass when starting a session.